The on-call Bundle is a Claude Tag Bundle that the API won't attach or detach: both requests return `400` for it. The same status comes back when either request names a Slack channel or Slack workspace that an on-call setup manages. These refusals apply in the Claude Tag API, which is in beta for Claude Enterprise organizations only.